**How long did Pendo need to build its AI-native product on Claude?**

Three months, according to Anthropic's customer Q&A with Pendo, the product analytics company. That Q&A gives the headline figure as "3 months to build an AI-native product" processing billions of data points, and it credits two Anthropic products: Claude Managed Agents, the APIs for building and deploying cloud-hosted agents, and Claude Code. The product discussed in the Q&A is Novus, which detects and fixes usability issues in the applications of Pendo's customers.